**Same headings, looser placeholders**

Open-ended placeholders let Claude shape a report around what the analysis turns up:

```markdown
# [Analysis Title]

## Executive summary
[Overview]

## Key findings
[Adapt sections based on what you discover]

## Recommendations
[Tailor to the specific context]
```

A closing line, "Adjust sections as needed for the specific analysis type.", completes what is the flexible report template for an Agent Skill on Claude Platform. Its strict counterpart keeps this skeleton but specifies a one-paragraph overview, three findings with supporting data, and numbered recommendations that are specific and actionable.